A member who finds **Share** and **History** unavailable in the Claude Console Playground, and whose new prompts and responses aren't being saved in the browser, may be working in a workspace encrypted with the organization's own key. Those are the Playground changes caused by CMEK (customer-managed encryption keys) on Claude Platform, and they take hold in any workspace that uses such a key.